Enterprise Frontier Safeguards (EFS), Anthropic's beta for Claude, goes in a new organization when a company has both a Business Associate Agreement (BAA) with Anthropic and Legacy Zero Data Retention (ZDR). In that situation the existing organization must not be confirmed as free of protected health information (PHI). That warning covers both channels: the Verification Portal and the Anthropic account team.